**Synced plugins still have to join a Claude Tag bundle**

Syncing a GitHub repository as a plugin marketplace doesn't place its plugins (packages of one or more skills) in any Claude Tag bundle. An admin can check a bundle's contents in its **What's in it** table, where rows typed **Plugin** are plugins and rows typed **Repository** are repositories. A plugin that has joined a bundle takes effect everywhere that bundle applies. To include a missing one, the admin opens the bundle's page, selects **Add** and then **Plugin**, and repeats the choice for each plugin wanted.